**Finding the types for API additions from a plugin your mod depends on**

Other plugins can extend the mods API (`$`) that a Claude Code mod's hooks call, and your editor needs declarations for those additions to type-check them. Claude Code, at v2.1.287 or later, generates them according to the `dependencies` list in your mod's `plugin.json`: every plugin named there gets a directory carrying its name. Look in that directory, under the mod's `.claude-plugin/types/` folder, for the `index.d.ts` file describing the plugin's additions.